**Where fee lines and face value are marked as protected in ACME Tickets**

Fee lines and face value are entered under `protected_fields` in the entertainment demo of anthropics/commerce-agents, and the rules for venue naming and account values are given as `domain_rules`. Analysis is switched off for this demo, while disclosures are switched on. All four settings are made in the file that defines the demo's two agent configs, `api/agent_config.py`.